**If Claude just says it's finished, the Ralph loop will stop on its own, won't it?**

No, a plain statement of being done is not the signal. In the Ralph Loop plugin for Claude Code, Claude signals completion by outputting a `<promise>` tag, for example:

```
<promise>TASK COMPLETE</promise>
```

The plugin's stop hook, which intercepts Claude's exit attempts and resends the same prompt, looks for this specific tag. If the tag never appears and no `--max-iterations` limit was given, the Ralph loop runs infinitely.